Hoping to let an engineer inspect everyone's packaging mockups, the team lead at a toy manufacturer moved her account from the `user` role to the `developer` role. She reloaded the internal design-review tool and saw the same short list of files as before.

Nothing is broken. On a self-hosted Claude Managed Agents server, the two roles have identical reach in the Files API, the preview feature that stores uploaded images and documents and an agent's outputs. With either role, a person reaches two groups of files: those that they uploaded themselves, and the files of sessions that they can read. Everything else is out of reach.

A colleague's mockup is within her reach only if it's among the files of a session that she can read. Access to every file belongs to administrators and to the server API key.